A startup founder with very few developers wonders whether software can draft the first version of a product on its own before people step in. etoro tried this for etoro Edge, its desktop workspace for active traders. "We ran a process where agents built the whole skeleton of the app autonomously for one week," CEO Yoni Assia explained in Anthropic's case study, "before we (aided by our agents) took over and refined it." After that week, three engineers and Claude carried Edge through thousands of commits from May to its July launch in 2026. According to etoro, engineers oversaw every change to the code, all of which AI wrote. The case study reported that Edge usage had grown every month since launch.